"Couldn't verify Remote Control eligibility" is a Claude Code error about Remote Control, the feature that connects claude.ai/code or the Claude mobile app to a session running on your machine. It means Claude Code could not reach the feature-flag service, which it queries to learn whether Remote Control is enabled for your account. The typical causes are an offline machine or a proxy that blocks the request. Retry once you have network access, or get details with this shell command:

```bash
claude doctor
```